Checking the stop reason remains necessary for an app that streams Claude responses, even if its SDK client retries refused requests on other models automatically. The cause is that certain refusals get no retry during a stream, so no fallback model takes them over. This limit belongs to client-side fallback, the SDK middleware feature that is in beta.